When someone wants an interactive tool for building SQL, designing an API, composing a regex, visualizing a pipeline or setting a cron schedule, the subject falls under data queries, APIs, pipelines or structured configuration. Claude Code's Playground plugin, which creates single-file HTML explorers with controls, a preview and a prompt to copy, covers these subjects with a dedicated template in its playground skill. That template is called data-explorer, and its file is `plugins/playground/skills/playground/templates/data-explorer.md` in anthropics/claude-plugins-official on GitHub.